Rent, insurance and the phone bill reach a yoga studio every month, and its owner asks whether bills this predictable will just get paid without her. Under the ap-processor skill in Anthropic's small-business plugin, they will not. The skill's coding rules separate two decisions. Recurring vendors code themselves reliably and should, so Claude can assign the account without asking. They do not approve themselves for payment. The rules put it this way: "Recurrence is evidence about the account code, not consent to spend." Her rent bill lands in the right account automatically and still waits for her approval. This matches the plugin's README, which says nothing sends, posts, or gets paid without the owner's say-so.